**`pdf_to_images.py` in a form layout Skill**

`pdf_to_images.py` is an example helper script for an Agent Skill, a folder of instructions and scripts that Claude loads when relevant. It converts a PDF form into page images:

```bash
python scripts/pdf_to_images.py form.pdf
```

After the conversion, the Skill tells Claude to analyze each page image and identify the form fields. Claude's vision capabilities let it see where each field sits and what type it is. The Skill author has to write `pdf_to_images.py`. The same technique applies whenever a Skill's inputs can be rendered as images.